Seventy-five formulas must be written for the sensitivity analysis in one Anthropic valuation template: three 5x5 grids at 25 cells apiece, none of them optional. The grids sit one above another at the bottom of the DCF (discounted cash flow) sheet, in rows 87 and below, and a separate sheet is ruled out. Rows 87-100 test WACC (weighted average cost of capital) against terminal growth, rows 102-115 test revenue growth against EBIT (earnings before interest and taxes) margin, and rows 117-130 test beta against the risk-free rate. The requirement comes from the `dcf-model` skill in the anthropics/financial-services GitHub repository.